Rewriting an earlier message in a Claude API conversation can cost a block of Claude's past reasoning, and so can sending the conversation to a different model. When a thinking block is dropped this way, the prompt cache for messages misses starting at that block. Before building history editing or model routing into an application, check the rules for both cases, which go by the name preserved thinking.